**Glossary: the vocabulary of `input_transformations` (Claude Messages API, beta)**

These terms apply to preserved thinking, the check on Claude Fable 5.1 and 5.2, Claude Mythos 5.1 and 5.2, Opus 5.5+, Sonnet 5.5+ and Claude Haiku 5.5 that a replayed `thinking` block still follows the conversation that produced it.

**`thinking-binding-controls-2026-08-01`.** The beta header that makes the report appear. When it is left off, the response has no `input_transformations` field and any drop is silent.

**`input_transformations`.** An array at the top level of the response body, a sibling of `usage`. Under the beta header, every response from a thinking-capable model has it.

**`[]`.** The clean result: nothing was dropped and nothing failed the check.

**Entry.** One object for each affected block, for example:

```json
{"type": "thinking_dropped", "path": "messages.7.content.0", "reason": "prefix_binding_mismatch"}
```

**`path`.** A position in the `messages` array as the client sent it.

**`thinking_dropped`.** An entry type. The API removed the block, and the block is not billed, for any `reason`.

**`thinking_mismatch_allowed`.** The other entry type. The block failed the prefix check, yet it went to the model unchanged and was billed.

**`prefix_binding_mismatch`.** A reason. The history in front of the block is no longer the one that the block was created under.

**`model_binding_mismatch`.** A reason. The conversation switched to a model that cannot read the block. Your code has no bug to fix here.

**`organization_binding_mismatch`.** A reason. A block from Claude Fable 5.2, Claude Mythos 5.2, Opus 5.6, Sonnet 5.5+ or Claude Haiku 5.5 was sent by another account.